A spreadsheet assistant built on Claude Sonnet 5.6 spends most of a session on small requests, such as renaming a column. Then the user asks it to find out why a quarterly forecast doesn't add up. The developer's workaround is to start a fresh conversation at a higher setting for questions like that one.

Claude Sonnet 5.6 has five effort levels, normally set with `output_config.effort` and defaulting to `medium`. To change the level partway through a conversation, use per-message effort. It lets the assistant stay in the same conversation and switch levels when the forecast question arrives.

Per-message effort is in beta on supported platforms, so confirm that your platform is one of them before removing the workaround. Choose the levels by testing quality and cost on real spreadsheet tasks, and try `max` last.